Marcus, a finance analyst at a retailer, is asked each month how much the company spent on Claude. He heard that organization management had arrived in Anthropic's Python SDK and hoped to pull the spending numbers the same way.

That part was left out of the release. When Anthropic brought the Admin API, its interface for managing an organization, to the ant CLI and the Python, TypeScript, C#, Go, Java, PHP, and Ruby SDKs as a beta on Aug 26, 2026, usage and cost reports were not included. Neither were the Claude Enterprise user-management and analytics endpoints. Anthropic said that these "remain curl-only for now." As of that date, Marcus had to request usage and cost reports with curl, the command-line tool for sending HTTP requests, and could not get them through `client.beta.organization` in the SDK or through the ant CLI.